**Moving a workload from `api.anthropic.com` to Claude Platform on AWS. Do we lose the option of zero data retention?**

You keep the option. Claude Platform on AWS follows the same data retention policy as the first-party Claude API, and zero data retention (ZDR) is available on request. The same is true of Claude Models on Google Cloud (Anthropic managed). On either platform, ask your Anthropic account representative.

ZDR is enabled per organization, so your account team must enable it for each new one; it does not extend automatically to other organizations under the same account. Amazon Bedrock and Claude Models on Google Cloud (Google managed) are different: the cloud provider is the data processor there, and its retention documentation applies.